**The `~/.claude/local/claude` path in the Python Claude Agent SDK**

`~/.claude/local/claude` is the location from which the Python Claude Agent SDK can use a locally installed Claude CLI (command-line interface). Version 0.1.7 of the SDK added support for a CLI at this path. The purpose was to enable development and testing with custom Claude CLI builds.